The `embedding` column in the March 2024 Claude Cookbook tutorial on RAG with Claude and MongoDB holds one VoyageAI vector per article. The vector is computed from the article's `description` field. In Python, pandas `apply` runs the tutorial's `get_embedding` function, which calls the `voyage-large-2` model, on every description in `combined_df` and assigns the results to this new column.

```python
combined_df["embedding"] = combined_df["description"].apply(get_embedding)
```